The Founder's Playbook, Anthropic's guide for people building AI-native startups, lists five kinds of work that it says AI can do in 2026. AI can write production code, conduct market research, synthesize competitive landscapes, draft investor materials and automate operational workflows. The list covers engineering, research, fundraising preparation and operations, and it appears in the guide's chapter titled "The startup lifecycle, rebooted for 2026."